A startup's finance analyst has a quote for a new customer support tool, and the annual license looks cheap. He suspects that the number on the quote is not what the company will end up paying.

The `/vendor-review` skill in Anthropic's Operations plugin (GitHub repository anthropics/knowledge-work-plugins) addresses this in the cost analysis part of its evaluation framework. That analysis is built on total cost of ownership, meaning the full cost and not just license fees. Beyond the license, it includes:

- implementation and migration costs
- training and onboarding costs
- ongoing support and maintenance
- exit costs, such as data migration and contract termination

The last item means that the price of leaving the vendor is counted before the company joins. To get this breakdown, the analyst runs `/vendor-review` with the vendor's name or proposal and provides the pricing and contract terms from the quote.